If Claude Desktop on third-party (3P) refuses a skill or an uploaded plugin because of its size or the types of files it contains, or if an accepted skill or plugin breaks because some of its characters were changed, one administrator setting can explain both. Size and file type limits and the character changes come with skill scanning, the optional check for malicious skills and plugins, and they apply while that feature is on.